Friday's review needs one clear comparison for a classroom quiz generator that was tuned for speed on the Claude API. The work was halted before one kept change could be tested by removal, and the developer considers paying for another run to fill that cell.

The hand-over of a measured latency search, which weighs many changes on an eval, places the two results, their ties and the baseline (the current setup) side by side. Each shows seconds at the chosen percentile, the second wait if one is tracked, quality, cost per task and the number of full passes over the eval. Under each result sits every kept change's share, the movement seen when that change alone is removed. For the change never removed, the developer enters its own measured ratio and labels it as such. Nothing more is billed just to complete the report.